**Why an authorization server appears in the Claude Tag Gateways table**

A row marked "Used by a connected authorization server. Manage it from the Authorization servers section." in the **Gateways** table is an authorization server's audience address, which is either its **Issuer URL** value or its token endpoint. Claude Tag's **Federated agent access** registers that address as a gateway. An organization with four gateways and one such address has therefore registered five addresses and can add no more, because it has reached the limit of 5 registered gateways per organization.